**Q: My agent harness starts a run, then holds the process open until Claude finishes. That seemed like the normal design. Any reason to change it for Claude Fable 5?**

There is one: duration. An autonomous run on Claude Fable 5 can extend for hours, and a blocking harness (the code that launches and supervises the run) would sit waiting that whole time. Consider restructuring it to check on the run asynchronously. Scheduled jobs are one way to do that: the harness kicks off the work and returns, and a job that fires on a schedule looks in on the run later. Treat this as a design change worth weighing for Claude Fable 5, not as a requirement of the model.